**My understanding is that scVI is for unlabeled scRNA-seq data and scANVI is for when I have labels. Does the Bio-Research plugin's scvi-tools skill agree?**

Yes. The skill's model selection guide, in Anthropic's knowledge-work-plugins repository, pairs each data type with a model and its primary use case. For plain single-cell RNA sequencing (scRNA-seq) data it names scVI, with three uses: unsupervised integration, differential expression (DE) and imputation. For scRNA-seq data that comes with labels it names scANVI, whose primary uses are label transfer and semi-supervised integration. The skill's decision tree makes the same split for integration: with cell type labels it points to scANVI, and without them to scVI. Batch correction with either model is covered in `references/scrna_integration.md`.